**Proving that your skill did the work**

Ivan's Claude Code plugin includes a skill for writing database migrations. His test replies look correct, but he has been scrolling through transcripts to see whether the skill was involved at all.

A `tool_used` grader in `claude plugin eval` (Claude Code v2.1.269 or later) automates that check. A grader is a pass/fail check applied after a run. Ivan adds `graders/skill-fired.md` to the case directory:

```markdown
---
type: tool_used
tool: Skill
input_match: '"skill"\s*:\s*"(?:[\w-]+:)?your-skill-name"'
---
```

He swaps `your-skill-name` for the skill's directory name under `skills/`, since that is the name Claude invokes it by. The grader passes if Claude invoked that skill at least once in the run, and the namespaced form `plugin-name:skill-name` counts too. This grader type is computed from the transcript, so it adds no judge cost.